**Q: I'm new to this and copying ideas from the `code-quality` sample plugin in plugin-dev. How does its code-standards skill want variables, classes and files named?**

The `code-standards` skill of that sample plugin, found in anthropics/claude-plugins-official, gives a convention for five kinds of names:

- Variables use camelCase in JavaScript and snake_case in Python.
- Functions use camelCase and are named as descriptive verb-noun pairs.
- Classes use PascalCase.
- Constants use UPPER_SNAKE_CASE.
- File names for modules use kebab-case.

Code elsewhere in the same skill shows several of these in use. `calculateTotal` is a camelCase verb-noun function name, `DataProcessingError` is PascalCase, and `MAX_RETRIES` is an UPPER_SNAKE_CASE constant. Only the rule for variables is split between JavaScript and Python.